Commuters send a city bus app a heavy stream of arrival questions, all handled by Claude Sonnet 5.5 on the Claude API. The engineer planning the upgrade borrowed a task list from a team on an older model and intends to flip every request over at once.

Claude Sonnet 5.5 differs from all other starting points for Claude Sonnet 5.6 in two steps. It is the only one with no step for replacing forced tool use with `auto` and strict tools. That step applies to Claude Sonnet 5, Claude Sonnet 4.6, Claude Sonnet 4.5, Claude Sonnet 4, Claude Haiku 5.5, and Claude Haiku 4.5, so it comes off the borrowed list.

It is also the only one with a step to move heavy traffic gradually on the Claude API. The engineer drops the single cutover and shifts the commuter load to `claude-sonnet-5-6` gradually.